**I'm exporting the full subagent history of a finished multiagent session in Claude Managed Agents. Will one request per list give me everything?**

Don't count on it, since both list endpoints involved are paginated. In Claude Managed Agents (beta), threads are the per-subagent event streams of a multiagent session, and an export needs two operations:

- ListThreads, `GET /v1/sessions/{session_id}/threads`, lists the session's threads.
- ListThreadEvents, `GET /v1/sessions/{session_id}/threads/{thread_id}/events`, lists the past events of one thread.

Page through ListThreads first, then page through ListThreadEvents for each thread. The Python and TypeScript methods are `client.beta.sessions.threads.list` and `client.beta.sessions.threads.events.list`. The Go equivalents are `client.Beta.Sessions.Threads.List` and `client.Beta.Sessions.Threads.Events.List`. Raw requests need the `anthropic-beta: managed-agents-2026-04-01` header.